Claude Managed Agents, Anthropic's composable APIs for building and deploying cloud-hosted agents, was integrated into Notion for capabilities that Product Manager Eric Liu named: it "can handle long-running sessions, manage memory, and deliver high-quality outputs over time." Liu said the result is that Notion's users "can now delegate open-ended, complex tasks, everything from coding to generating slides and spreadsheets, without ever leaving Notion."